An energy utility's developer tools team applied through a link from its Claude-based code review vendor and was approved. The team lead assumed the protections would start on their own, but nothing has been set up yet.

Enterprise Frontier Safeguards (EFS, in beta) has to be turned on, and it reaches requests through a vendor only if that vendor supports it. The company's part happens in the Verification Portal, Anthropic's site for applying to programs:

1. Read what getting access changes.
2. At https://portal.anthropic.com, open **Enterprise Frontier Safeguards** under **Programs** and click the setup button shown, such as **Finish setup**.
3. Answer how each organization is used, following the setup guide's definitions of internal use and customer use.
4. Confirm the program requirements and accept the terms, which the company can't undo itself.

Afterward, the lead asks the vendor how to set up the bucket and key.